The early-removal check in a Claude Enterprise MCP tunnel certificate option change decides whether the first install comes down before the second is set up. It applies only when three things hold together. The second install needs a certificate authority (CA) that the tunnel doesn't have yet. Another install uses the tunnel's second CA. And no other install, apart from added hosts, shares the first install's CA. If any one is false, skip the step.